**Q: Is this a bug? I have Claude Code Remote Control connected and pushes enabled, but I got nothing on my phone while I was typing away in the terminal.**

That is expected behavior. Claude Code skips mobile push notifications while you type in the connected terminal, meaning the terminal whose session Remote Control links to claude.ai/code and the Claude mobile app. A missing push during typing therefore doesn't indicate a broken setup.

If you want fewer pushes whenever you're at the machine, typing or not, there is a separate option. Outside server mode, set the `CLAUDE_CLIENT_PRESENCE_FILE` variable to a marker file path to skip pushes for permission prompts and questions, with a tool that creates the file on screen unlock and deletes it on lock.